Someone whose employer holds rights to intellectual property they create, including their Contributions to Anthropic's claude-tag-plugins project, must be able to represent that one of three conditions holds. The employer has given permission to contribute on its behalf, has waived those rights for the Contributions, or has executed a separate Corporate Contributor License Agreement with Anthropic. Every Contributor also represents being legally entitled to grant the license. Both representations appear under Legal Entitlement, Section 4 of the Individual Contributor License Agreement v2.2.